**Counting all files matched by a truncated `Glob` search (TypeScript Agent SDK)**

A truncated list of paths from the `Glob` tool doesn't show how many files matched in total. On Claude Code v2.1.191 or later, the TypeScript Agent SDK supplies a pre-truncation count. That count can itself fall short when the underlying search cut off its own output, and then it should be read as "at least this many". In `GlobOutput`, the count is `totalMatches`, and `countIsComplete` set to false marks it as a minimum.

```typescript
function describeCount(output: { totalMatches?: number; countIsComplete?: boolean }) {
  if (output.totalMatches === undefined) return "count unavailable";
  return output.countIsComplete === false
    ? `at least ${output.totalMatches} files`
    : `${output.totalMatches} files`;
}
```